# Decision Guide: Which Check to Run on a Slash Command

The command-development skill in Anthropic's plugin-dev plugin (claude-plugins-official repository) includes testing-strategies.md, a reference for testing Claude Code slash commands ahead of deployment and distribution. Its stated rationale is that testing makes sure commands work, cope with edge cases and give users a good experience, while a systematic method finds problems early and builds confidence in reliability. Its first four levels are syntax and structure validation, frontmatter field validation, manual command invocation, and argument testing. Each answers a different question.

**Is the file in the right place and well formed?** Use Level 1.

```bash
test -f .claude/commands/my-command.md && echo "Found" || echo "Missing"
ls .claude/commands/*.md
head -n 20 .claude/commands/my-command.md | grep -c "^---" # Should be 2
```

The three lines test the location, the `.md` extension, and whether the YAML frontmatter has both its opening and closing markers.

**Are the frontmatter values acceptable?** Use Level 2. The example script validate-frontmatter.sh allows `sonnet`, `opus` or `haiku` in the `model` field and exits with an error on any other value. It does not judge the contents of `allowed-tools`, since it only confirms that the field exists:

```bash
if echo "$FRONTMATTER" | grep -q "^allowed-tools:"; then
  echo "✓ allowed-tools field present"
  # Could add more sophisticated validation here
fi
```

**Does the command actually run?** Use Level 3. Launch Claude Code with `claude --debug`, find the command in `/help`, and invoke it once with no arguments and once with valid ones. Watch `tail -f ~/.claude/debug-logs/latest` for errors or warnings.

**Does it handle what the user types after its name?** Use Level 4, argument testing.